Deleting an entry from `tools` looks like the obvious way to retire a tool, yet on Claude Haiku 5.5 it breaks preserved thinking. The Claude API ties every `thinking` block to the tool set in place when the block was produced, so a shrunken or grown set no longer matches. To keep earlier reasoning valid, leave the entry where it is and express the withdrawal append-only, with `tool_removal`. A tool that arrives mid-conversation is introduced the matching way, with `tool_addition`.